Mei, a freelance DevOps consultant, has been hired to put a client's Claude setup into Terraform. She needs the exact address of Anthropic's own provider, she wants to read how it works before relying on it, and she has to tell the client how stable it is.

The official Anthropic Terraform provider, announced in beta on Dec 3, 2026, manages Claude Platform resources as code. It is installed from the Terraform Registry with this source value:

```hcl
source = "anthropics/anthropic"
```

Its source code is in a GitHub repository, so Mei can read the implementation there. On stability, Anthropic gives a direct warning: "Resource types and arguments can change during the beta." Mei should pass that condition on to her client, since code written against the beta provider may have to be adjusted if a resource type or argument changes.